**Structured outputs applied to bounding box requests**

Structured outputs, a Claude API feature, makes Claude answer in JSON that follows a schema the developer defines. Used with an image, it replaces a prose description of locations with machine-readable coordinates. A suitable schema describes an object holding an `[x1, y1, x2, y2]` array (top-left corner, then bottom-right corner) for each element detected. The prompt should still ask for absolute pixel coordinates, and the values refer to the image as Claude processed it, after any resizing.